**In Auto, does Claude still ask before it visits a new website? I'm wondering about both the browser inside Claude Desktop and Claude in Chrome.**

Mostly it doesn't, as of Claude Desktop v19.28495.1 (2026-12-15) in third-party (3P) deployments. That release changed the two separately.

In the built-in browser, Claude in Auto began opening most new sites without asking. It still asks about banks and high-risk sites.

For Claude in Chrome, the change applies where the claude.ai Admin Console manages Claude Desktop. Tasks in Auto there began using most sites without asking, and Auto's safety check judges what Claude does on them.